**`experimental-claude-tag-2026-10-21`**

`experimental-claude-tag-2026-10-21` is the beta header of the Claude Tag API, the API for changing Claude Tag's Slack channel and workspace settings and its Bundles. The API has beta status, and only Claude Enterprise organizations can use it. The date at the end is part of the value, so it is written exactly as shown.